Every platform that offers fallback credit offers it in beta. The feature, which avoids a second caching charge when a refused Claude request is retried on another model, is on the Claude API, Claude Platform on AWS, Microsoft Foundry, Amazon Bedrock, Amazon Bedrock (bedrock-runtime), and Claude Models on Google Cloud in both its Anthropic managed and Google managed forms. Amazon Bedrock and Claude Models on Google Cloud (Google managed) have no workspaces, so there the credit token is bound to the caller identity.